**Test plan for a script that generates a hillclimb results page**

Scope: a script that writes a static results page alongside `report.html` for a hillclimb, the round-by-round improvement loop in the Claude API eval workflow. The flow directory is the folder that holds the run's files. A rep is one repeated attempt at a case.

1. *Trace links.* Given a score cell whose trace file exists, the cell links to that file.
2. *Bulk content.* Given a fixture with long transcripts, tool results and large artifacts, the output holds links to them and not their contents. Inlined copies would grow as cases x reps x rounds.
3. *Test-split files.* Given a test case with a transcript, an artifact and a judge explanation, none of the three is embedded or quoted, and each is represented by a link. Use invented fixture files here, because the session that proposes changes may never open the real ones.
4. *Context for a grade.* Given a graded train case, the expected result and the grader's reasoning appear beside the grade. Given a graded test case, the judge explanation is a link only.
5. *Readable flow directory.* Given a setup in which the app under test can read the flow directory, no expected answer appears anywhere on the page.
6. *Missing cost.* Given a variant whose cost could not be computed, the cell reads "not measured". The test fails if the cell shows `$0`.